After reading about systems in which one model plans work for several others, a developer named Priya wants to rebuild three features of her shopping app that way: a one-line product summary, an instant reply box, and a job that always translates listings into the same four languages.

None of the three fits. The Claude Cookbook recipe on the orchestrator-workers pattern (December 19, 2024), in which an orchestrator LLM chooses subtasks and delegates them to worker LLMs, names three cases to avoid:

- Simple, single-output tasks such as the summary, where the pattern adds unnecessary complexity.
- Work where latency is critical, such as the reply box, because multiple LLM calls add overhead.
- Subtasks that are predictable and can be pre-defined, such as the four translations, where simpler parallelization is the better choice.